Before a panel on remote work, an HR manager realizes he has read only articles that support his view. He can't name the best points the other side will make, and he has nobody who will argue them with conviction.

The Research Phase of the Debate Practice Simulator, the React artifact that Claude builds in the Claude Academy debate practice example, addresses both gaps. An artifact is an interactive tool that Claude creates. In this first of the simulator's three phases, Claude generates a research brief analyzing the 3 strongest opposing arguments with evidence. It also creates an opponent persona, a simulated debater that holds the opposing view. To get something similar, the manager gives Claude his topic and asks for an artifact that lets him practice against the strongest possible opponent.